**AI Fluency for Scientists (beta) on planning and context**

AI Fluency for Scientists (beta) on Claude Academy advises doing two things before giving an AI your work: plan how you will collaborate with it, and decide what data you feel comfortable sharing. That advice comes in "Lay the groundwork." The next part, "Give AI the context and goals it needs," notes that AIs tend to give generic answers without context about your work. It shows what an AI needs to know and how to make that context persist between sessions.